**Q: I need to explain the life of a scheduled message in my html-plan page: waiting, going out, done. Is there a block for that?**

The `doc-machine` element in html-plan draws a lifecycle, with the screen for each state.

```html
<doc-machine name="msg">
<script type="text/plain">
machine msg initial scheduled
state scheduled   # Saved. Waiting for its time.
state sending     # The worker holds it.
state sent      final   # Moved to Sent.

scheduled -due->    sending   : at send_at
sending   -ok->     sent      : 250
</script>
</doc-machine>
```

The `machine` line names the machine and its initial state. States take the form `state id [final]  # one short sentence`, and arrows take the form `from -event-> to : label`. An arrow shows its label, or the event name if it has none, so keep labels to a key, a code or two words.